Audit logs for Enterprise organizations capture two kinds of administrative change related to Claude's Microsoft 365 connector: connecting or disconnecting a Microsoft Entra tenant, and changing blocked labels. One event is absent. When label blocking refuses content, the refusal isn't recorded as a separate event in Claude's audit logs.